**Should every error I raise in anthropic-sdk-python be an `AnthropicError`? I figured one root class for everything was the idea.**

Not every one. The CLAUDE.md guide for Anthropic's Python SDK splits errors by cause. An error caused by logic specific to the SDK or the API is an `AnthropicError` subclass. Its examples are a failed token exchange, a missing extra, and credentials, a region or a project that can't be resolved from the arguments, the environment and cloud config.

An error that any Python library would raise the same way uses the builtin. That means `TypeError` for an argument of the wrong type, and `ValueError` for a value that is out of range or for arguments that can't be combined.